# Decision guide: resuming a Claude Code session that ran in a worktree

A Claude Code session is *isolated* in a git worktree, a separate checkout with its own branch, when you start it with `--worktree` but not `--tmux`, or when Claude moves it there with the `EnterWorktree` tool. The way you resume decides where the session lands.

**You chose to keep the worktree at exit.** Run this from the main checkout, with the session ID that was printed on exit:

```bash
claude --worktree <name> --resume <session-id>
```

For `<name>`, use the folder name under `.claude/worktrees/`, replacing each `+` with `/`.

**The session ended isolated and you didn't exit it.** No `--worktree` flag is needed, because Claude Code returns the session to its worktree and keeps it isolated. Interactive resumes, `--continue` and `--resume` with `-p`, and the Agent SDK all behave this way. Use `--resume` from the main checkout or another directory of the repository. Launching from inside the worktree also works when Claude Code created it with git under `.claude/worktrees/`; other worktrees can be declined from inside, so launch those from the main checkout.

**You want the latest session.** `--continue` picks the most recent session recorded under the directory you start from. On v2.1.359 or later, and in interactive mode, it can also pick a more recent session that started in that directory and crashed in a worktree under `.claude/worktrees/`.

**You want a fork of the session.** With `--fork-session`, the forked session starts in the directory you launched Claude from, and the original session's worktree is left untouched.